**The `mantle` upstream provider**

`mantle` is a Claude apps gateway upstream provider that sends inference to Amazon Bedrock's Mantle endpoint. Every gateway replica must run Claude Code v2.1.283 or later to use it. Bedrock guardrails don't cover this path: the gateway applies no guardrail to requests bound for Mantle. For a `gateway.yaml` that lists a `mantle` upstream while any `bedrock` upstream sets `guardrail`, the gateway refuses to start.